**Tool runner or streaming: do I have to pick one?**

*A colleague told me the tool runner in the Claude API's Python SDK only hands back finished messages, so our chat UI can't use it. True?*

Your colleague is mistaken. The Python tool runner, the SDK's beta helper that loops over turns and executes your tools, can stream. Pass `stream=True` to `client.beta.messages.tool_runner(...)`. Every iteration of the runner then gives you one stream for one turn. You read that stream event by event, and `get_final_message()` on it returns the accumulated message for the turn.

```python
# runner comes from client.beta.messages.tool_runner(...) with stream=True
for stream in runner:
    for event in stream:
        print(event.type)
    message = stream.get_final_message()
```

The outer loop advances through turns, and the inner loop advances through the events of a single turn.